What will run, in which order, for how long, at what price, and what exists afterward? A user facing a broad eval comparison of latency changes for a Claude API workload should get all five answers up front, with the price given as a range. The same overview lists the included levers (latency changes), gives each excluded lever a line with its reason, and records the budget for measuring and the cost limit. This overview is the plan, the first stage of the measured search.